**Which model family tends to ask a follow-up question?**

When a prompt sent through the Claude API doesn't carry enough information for all of a tool's required parameters, the model can ask the user or fill in a reasonable value itself. Recognizing the gap and asking is far more typical of Claude Opus (for example, Claude Opus 5.6). Either outcome is possible with Claude Sonnet (for example, Claude Sonnet 5.6), and prompting it to think before the tool request favors asking. Treat these as tendencies without a guarantee, especially for ambiguous prompts and less capable models.